A backend developer at an online publisher wrote a small wrapper that inspects every Model Context Protocol (MCP) response and drops unwanted content before it reaches an agent. He has copied the wrapper into five services and wonders whether MCP could one day handle the pattern.

The MCP Enterprise Interest Group explores this as interceptors and middleware, meaning request/response interception in MCP pipelines. The use cases it names include PII redaction, compliance validation, content filtering, and hallucination detection. His wrapper is a content filtering case.

The group is gathering requirements that may inform future specification work on middleware patterns, so this is exploration and not a promised protocol feature. He can contribute by describing what his wrapper needs to see and change in requests and responses.